The streaming Messages API and the Message Batches API are the two options to consider for long-running Claude API requests, particularly any that last over 10 minutes. Avoid a large `max_tokens` value unless you use one of them. The reason is that some networks might drop idle connections after a variable period, and the request can then fail or time out with no response from Anthropic.